**My whole stack is outside Python. Am I right that the Claude Cookbooks won't be any use to me, and do I need anything special to follow along?**

That belief is mistaken. The code examples in the Claude Cookbooks (the anthropics/claude-cookbooks repository on GitHub) are primarily written in Python, but the concepts behind them can be adapted to any programming language that supports interaction with the Claude API. You would read the Python as a model and rewrite the approach in your own language. As for what you need: to make the most of the examples, you should have a Claude API key.